**What outcomes can a single request in a Claude message batch have, and how do I branch on them in Go?**

Four: succeeded, errored, canceled and expired. The Go SDK represents each with its own type, and a type switch on `result.Result.AsAny()` tells you which one you have. Here `result` is one item from the `client.Messages.Batches.ResultsStreaming` stream:

```go
switch r := result.Result.AsAny().(type) {
case anthropic.MessageBatchSucceededResult:
    fmt.Println(result.CustomID, len(r.Message.Content))
case anthropic.MessageBatchErroredResult:
    fmt.Println(result.CustomID, r.Error.Error.Type)
case anthropic.MessageBatchCanceledResult:
    fmt.Println(result.CustomID, "canceled")
case anthropic.MessageBatchExpiredResult:
    fmt.Println(result.CustomID, "expired - resubmit")
}
```

An expired request needs to be resubmitted, so record its `CustomID`. Cover all four cases when you process Message Batches API results.